When an MCP (Model Context Protocol) client sends `Mcp-Name: foo` while the body says `"params": {"name": "bar"}`, the header and the body name different tools, and the server must refuse the request. The same holds for `Mcp-Method: tools/call` paired with `"method": "prompts/get"`, and for a valid body that lacks the required `Mcp-Method` header. `Mcp-Method` and `Mcp-Name` are the headers that mirror body fields on the Streamable HTTP transport. The mandated response is HTTP 400 with error code `-32001`, as set by SEP-2243, created 2026-02-04, a Final proposal that omits later protocol changes.